The server's credential is the element of a Claude API call that identifies your organization when you run self-hosted Claude Managed Agents. Two other markers on the call don't single out your deployment on their own. `User-Agent` names the server software and its version, and the `cma-server` label, sent as `metadata.user_id`, reads the same on every server.